**`cacheScope: "public"` in an MCP `prompts/list` result**

`cacheScope: "public"` is one of the two cache scope settings for a `prompts/list` result in version 2026-07-28 of the Model Context Protocol (MCP) specification, the other being `"private"`. It states that the response does not contain user-specific data. As a result, any client or intermediary, such as a shared gateway or a caching proxy, MAY cache the response and serve it across authorization contexts.

```json
"cacheScope": "public"
```